**Reading and editing plugin marketplaces from Rust**

An organization's plugin marketplaces are listed with `GET /v1/organizations/plugin_marketplaces`, which the Anthropic Rust SDK returns as `Page<BetaPluginMarketplace>`. One marketplace is identified by `marketplace_id`: a `GET` to `/v1/organizations/plugin_marketplaces/{marketplace_id}` reads it and a `POST` there modifies it, with a `BetaPluginMarketplace` as the result either way. The matching beta methods are `list(PluginMarketplaceListParams)`, `retrieve(PluginMarketplaceRetrieveParams)` and `update(PluginMarketplaceUpdateParams)`, available on `client.beta().organization().plugin_marketplaces()`.

```rust
// params: PluginMarketplaceUpdateParams; returns BetaPluginMarketplace
client.beta().organization().plugin_marketplaces().update(params).await
```